A freelance copywriter uses Claude regularly but gets lost when clients talk about how it operates under the hood. Phrases from their conversations pile up in a note on his phone, and he wants one introduction that ties them together instead of looking each one up separately.

The video in Claude Academy's "Generative AI fundamentals" lesson, part of the AI Fluency Framework Foundations course, covers that ground. It explains how large language models (LLMs) like Claude work and how they learn through pre-training and fine-tuning. It also discusses concepts such as context windows and emergent capabilities, and it introduces generative AI as AI that creates new content.

He can watch the video with his list of terms beside him. The lesson offers both a summary and a transcript, so he can revisit a concept in text afterward.